An update to a telemetry destination in the Claude API can change some trace settings without restating the others, because any trace field missing from the update stays at the value already stored. Leaving the same field out when first registering the OpenTelemetry destination gives it the default instead. These are the two requests involved:

```
POST /v1/organizations/telemetry_destinations
POST /v1/organizations/telemetry_destinations/{destination_id}
```

Both the create request (first line) and the update request (second line) express trace settings through the object named `TelemetryDestinationTracesParams`.